**Turned down for Enterprise Frontier Safeguards. How soon can we try again?**

That depends on what the application's page in the Verification Portal tells you. **Not eligible yet** appears when Anthropic didn't approve the Enterprise Frontier Safeguards (EFS) application, and also when an approval has ended. Check whether the page says when you can apply again. If it does, hold off until that time arrives and then click **Apply again**. If it names no such time, click **Contact support** instead. EFS is in beta, and this portal flow serves Claude Platform, Claude Platform on AWS and Claude Models on Google Cloud (Anthropic managed).